Prompt responses to Anthropic's Safety Cases depend on noticing them early, so teams check the Safety Cases API (beta, within the Compliance API) on a regular schedule. Each check asks what happened since the previous one: which cases opened, which closed, and which got a Safety Notice, meaning a message from Anthropic. The starting point for that question is the highest `updated_at` seen so far, which the job stores between runs. The very first run has nothing stored and sends no such filter. Every later run sends the stored time as `updated_at[gte]`.